**`write:claude_tag` covers `DELETE`, so why not Bundles or spend limits?**

Holding a key that can call every `POST` and `DELETE` endpoint doesn't make every Claude Tag change scriptable, because some tasks lie outside the beta Claude Tag API (Claude Enterprise only) altogether. Removing a Claude Tag Bundle is one. Adjusting Claude Tag spend limits is another, and so is editing a setting beyond the six that the API handles. For each of them an administrator works in claude.ai.